**Q: I've worked on plenty of Ruby projects where rubocop handles all the formatting. Same deal in the anthropic-sdk-ruby repo?**

Only partly. The repository for the Anthropic SDK for Ruby, anthropics/anthropic-sdk-ruby, splits the work between two tools according to file extension. Its CONTRIBUTING.md assigns rubocop to the `*.rb` files, where it does both linting and formatting. For `*.rbi` and `*.rbs` files, the formatter is a different tool, syntax_tree, which covers both of those types. To format and fix all lint issues automatically, the guide gives this command:

```bash
$ ./scripts/format
```